**Q: Which tools should I allow for a Claude Code plugin agent that only analyzes code? And for one that runs tests?**

The agent-development skill in Anthropic's plugin-dev toolkit lists common tool sets for the optional `tools` frontmatter field, the array of tool names that restricts what an agent can use. For read-only analysis the set is:

```yaml
tools: ["Read", "Grep", "Glob"]
```

For testing, the skill lists `["Read", "Bash", "Grep"]`. Code generation uses `["Read", "Write", "Grep"]`. Full access comes from omitting the field or from using `["*"]`. The three restricted sets all include `Read` and `Grep`; they differ in whether the remaining tool is `Glob`, `Bash` or `Write`.